**Two flags with the same name**

A data analyst named Rafael only wants Claude to run a script over sales figures. He finds a flag named `code_execution` set to false for his model and nearly abandons the idea.

He read the wrong entry. The Claude Models API (`GET /v1/models`) has two, and they answer different questions:

- `capabilities.code_execution` says whether code that the model runs in the code execution tool can call the request's other tools. Programmatic tool calling relies on this, as does dynamic filtering for web search and web fetch.
- `capabilities.server_tools.code_execution` says whether the model supports the code execution tool itself, and is true when at least one version of the tool is supported.

For running a script, Rafael checks the nested entry under `server_tools`. The top-level entry matters once he wants that script to call another tool from his request, such as his own inventory lookup.